**`left_click` with `"text": "shift"`**

`left_click` becomes a shift+click when its optional `text` input names the modifier. This is how Claude extends a selection with `computer_toolset_20260801`, the Claude API computer use toolset:

```json
{
  "type": "tool_use",
  "id": "toolu_01Qg8m3XqC5aRy7tD2eS4jUg",
  "name": "left_click",
  "toolset_name": "computer",
  "input": { "coordinate": [500, 300], "text": "shift" }
}
```

Accepted values are `shift`, `ctrl`, `alt`, `super` (the Command or Windows key), or several joined with `+`, as in `ctrl+shift`. The keys stay down only during that click or scroll, which sets `text` apart from the `hold_key` member.